**The session never asked about trust, so the review won't start**

A Claude Code session can begin without asking whether you trust its folder. If that folder is untrusted, an in-session review may halt with `Ultrareview did not start: "<folder>" is not trusted, and this session started without asking whether you trust it`. The affected commands are `/ultrareview` and `/code-review ultra`. The remedy needs a new session: make sure `IS_DEMO` isn't set, launch `claude` in the folder, accept the workspace trust dialog, and enter the review command there.